# FAQ: MCP, skill, and marketplace attribution on Claude Code's cost counter

These answers concern `claude_code.cost.usage`, the OpenTelemetry metric that Claude Code increments after API requests. Setting `OTEL_LOG_TOOL_DETAILS=1` replaces the placeholders described here with real names.

**What do `mcp_server.name` and `mcp_tool.name` identify?**
They name the MCP server and tool whose result the request consumed. A request that consumed no MCP tool result has neither attribute.

**Which server names appear as they are?**
Built-in, claude.ai-proxied, and official-registry names appear verbatim. A user-configured server can be reported as `"custom"`, and tool names follow the same redaction, with one exception described below.

**What is a value shaped like `plugin_<plugin>_<server>`?**
From v2.1.312, it is the name of a remote server with a fixed URL that a plugin from Anthropic's official marketplace declares. The exception applies here: `mcp_tool.name` can read `"custom"` although the server name is shown.

**Why does that server read `"custom"` in some sessions?**
The name is replaced when the plugin's marketplace copy didn't come from Anthropic's registered source. One example is a copy mounted from a seed directory in a cloud session.

**Why is `marketplace.name` often missing?**
It names the marketplace that the owning plugin was installed from, and Claude Code emits it only for official-marketplace plugins. `OTEL_LOG_TOOL_DETAILS=1` doesn't widen that.

**How does a request get a `skill.name`?**
The Skill tool or a `/` command sets it, and a spawned subagent inherits it. Built-in, bundled, user-defined, and official-marketplace plugin skills appear verbatim. Third-party plugin skills can read `"third-party"`. With no active skill, the attribute is absent.